Release notes for a mobile puzzle game are drafted by Claude Opus 5.6 from a list of merged changes. The developer wants a playful one-line headline followed by terse bullets, but a long paragraph describing that house style yields a different shape every week.

Showing Claude finished samples is the tool for this. The technique is called few-shot or multishot prompting: the prompt contains examples of the wanted output. For current Claude models, including Claude 4.6 and later models and Claude Haiku 4.5, examples are one of the most reliable ways to steer output format, tone, and structure, and a few well-crafted ones improve accuracy and consistency.

So the developer picks several past release notes that the team liked and places them in the Claude API prompt, each paired with the change list that produced it.